**The Windows profile grant in srt: configuration paths**

Anthropic Sandbox Runtime's profile grant on Windows (alpha), a read permission for sandboxed commands, exposes the configuration of Maven, pip, NuGet, Gradle and git through `.m2`, `%APPDATA%\pip`, `pip`, `%APPDATA%\NuGet`, `.gradle`, `.config\git` and `.config\pip`. It also covers `%APPDATA%\Python`, the Python user site-packages, and `.pyenv`, pyenv-win's Pythons. The rest of `.config` is not readable, and the credential stores under `.config` and `.gradle` stay denied. Of the files in the profile directory itself, only `.npmrc` and `.gitconfig` are readable.